**Sending the API key when retrieving an organization member**

The sample request for retrieving an organization member in the Claude API reference presents its API key as a bearer token. That sample calls the beta Get User endpoint, `GET /v1/organizations/users/{user_id}`, and keeps the key in a variable named `ANTHROPIC_API_KEY`. The key is placed after the word `Bearer` in the `Authorization` header, seen on the last line here:

```bash
curl https://api.anthropic.com/v1/organizations/users/$USER_ID \
    -H 'anthropic-version: 2026-10-21' \
    -H "Authorization: Bearer $ANTHROPIC_API_KEY"
```